To keep conversations tidy, the author of a podcast show-notes agent deletes the previous time marker before adding a fresh one on each turn. With prompt caching on, that cleanup is a mistake, because the next request needs its prefix to match what was cached.

In the elapsed-time clock setup Anthropic measured with Claude Opus 5.5 on the Claude API, earlier clocks stay in place. Each request only adds a new marker, such as `[elapsed 252s]`, to the end of the newest `user` message, so the cached prefix still matches on the next request. A long run ends up looking like this:

```text
first user message   ... [elapsed 0s]
later user message   ... [elapsed 41s]
newest user message  ... [elapsed 252s]
```

The system prompt doesn't change during the run. If the show-notes agent starts helpers for transcript lookups, every agent in that team reads the same clock.